**The `From claude.ai:` block in `claude plugin marketplace list`**

`From claude.ai:` heads the last part of the text output of `claude plugin marketplace list`. It appears if your terminal sessions sync plugins from your claude.ai account, and it requires Claude Code v2.1.273 or later. The block names the marketplaces that claude.ai lists for your account and that you haven't added yet, both git-based and hosted ones. Running the command with `--json` omits the block, because JSON output covers configured marketplaces only.